**Q: Which URL gives me the settings that apply to one of the organizations under our parent in the Compliance API? Can I use the same URL for the parent?**

Call Get effective organization settings, putting the linked organization's UUID in the path:

```
GET /v1/compliance/organizations/{org_uuid}/settings
```

Each request reads one organization and returns the settings in force for it. The target has to be one of the organizations linked under your parent organization. The parent organization itself is not a valid target, so this URL won't work for it. To cover several organizations, take each `uuid` from the List organizations endpoint (`GET /v1/compliance/organizations`) and call the settings endpoint once per linked organization. Your Compliance Access Key needs the `read:compliance_org_data` scope.